Owen writes software for a second-hand marketplace where one listing describes a guitar and the next a lawnmower. He cannot list the fields in advance, and his catch-all table of optional columns keeps growing. Claude's tool use on the Claude API also covers the case where the exact JSON object shape is not known up front. The Claude Cookbook's JSON extraction recipe (April 3, 2024) gives the tool an open-ended schema and lets the prompt explain how to fill it in.

```python
tools = [
    {
        "name": "print_all_characteristics",
        "description": "Prints all characteristics which are provided.",
        "input_schema": {"type": "object", "additionalProperties": True},
    }
]
```

This Python definition has no `properties` and no `required` list. Owen's prompt therefore has to carry the instructions, telling the model (`claude-haiku-5-5` in the recipe) that each key is a characteristic's name and each value is that characteristic's value.